Accuracy did not depend on the timing of cache-breaking changes across three arms of Anthropic's long triage-agent test on Claude Sonnet 5 with the 5-minute prompt cache. The changes were a switch from low to default effort and one added tool. Each arm averaged 14.2 of 20 labels: no changes, changes mid-session, and changes on the first request after the first compaction (context summarization). Cost per session did differ, at $0.81 USD, $0.95 USD and $0.75 USD. The third arm's total is below the first because of its earlier low-effort requests and second compactions in two no-change sessions.